**I assumed Cowork was a "local" product. Why are some Cowork sessions missing from my Compliance API export?**

*My job only calls the local session endpoints.*

The Compliance API sorts Cowork sessions by where they run. When a user runs Cowork on their own machine while signed in with a Claude Enterprise account, the local session endpoints return it. When the Cowork session runs in the cloud, it's a remote session, and the remote session endpoints return it. Your export therefore needs to query both families.

Adding the remote family also brings in Claude Tag sessions started in Slack and sessions in the new projects experience. Coverage of those two is in beta, whereas Cowork coverage is stable.